A design agency rolled out its LLM gateway to Claude Code through managed settings, and terminal sessions now show up in the gateway log. Elena, the systems administrator, notices that several web developers who prefer the desktop app never appear in the log at all.

The desktop app needs a separate delivery, because it gets its gateway routing from a different place: its third-party inference configuration. That is a file of its own, distinct from the managed settings file that carries `ANTHROPIC_BASE_URL` and the credential.

Elena's fix is to deploy the third-party inference configuration file through MDM, next to the managed settings she already pushes. With both files on a machine, desktop sessions route through the gateway too. Afterward she asks one of the web developers to send a prompt from the desktop app and watches the gateway log for the request.